An application that points Claude to a PDF by URL, or refers to an image through a `file` source, has to change those blocks before it can count their tokens. The fix is to encode the image or PDF as base64 and send that data. Left unchanged, `image` and `document` blocks with a `url` or `file` source trigger an `invalid_request_error` from the Claude API token counting endpoint, `messages/count_tokens`, although the Messages API accepts the very same blocks.